One interactive `ant auth login` yields a token for at most one workspace, which limits a developer who uses the Claude Platform `ant` CLI across several. The solution is a separate sign-in per workspace, each stored under its own name, for example `ant auth login --profile other-ws`. The workspace is selected in the browser unless `--workspace-id` supplies it. Since that login leaves `other-ws` as the active profile, `ant profile activate default` restores the day-to-day one. These stored sign-ins are called named profiles.